The user profile named on an Enterprise Frontier Safeguards (EFS) Safety Case doesn't guarantee that every listed message is that customer's, because the case can list other customers' messages too. A platform therefore trims the case before showing it, keeping only the messages it sent with that customer's user profile. To learn which customer a message belongs to, the platform looks up the message ID in its log of message IDs.